"Putting it all together and next steps" is the last section of lessons in the Claude Academy course "AI Capabilities and Limitations". It comes after the Steerability section and holds two lessons: "When Properties Collide" and then "Next Steps". No further lessons follow it, and the remaining items in the course outline are the course quiz and the completion badge.